**Where the KMS key and IAM role appear in a listed external key**

To see which AWS KMS key, region and IAM role an external key config refers to, read the provider details nested in the entry. The Claude API's sample response for List External Keys (`GET /v1/organizations/external_keys`) gives the key as `arn:aws:kms:us-east-1:111122223333:key/abcd1234-5678-90ab-cdef-000011112222` under `kms_arn`, the role as `arn:aws:iam::111122223333:role/anthropic-cmek` under `role_arn`, and `"us-east-1"` under `region`. A `type` of `"aws"` sits beside them. All four values are inside the object named `provider_config`.